**Q: I've collected my test inputs for picking a Claude model. Do I begin with the best model and work down, or the other way around?**

Work upward from the cheapest tier. With your evaluation set (20 or 30 representative inputs from your real workload, scored against what good output means for your app), follow this order in the Claude API:

1. Run the examples through Claude Haiku 4.5 (`claude-haiku-4-5`). If the quality holds, stop, and you've saved a lot of money.
2. If it doesn't hold, step up to Claude Sonnet 5 (`claude-sonnet-5`).
3. Use Claude Opus 5 (`claude-opus-5`) only when the task needs it.

Opus comes last because it's the slowest and highest cost of these three core model families.